Support staff at a moving-company quote generator keep asking engineers when a client has to repeat the Claude sign-up step. The engineers want a short checklist to hand over.

For Linked billing on Claude Platform, which uses the beta Claude Platform OAuth service, a customer must be linked again in these cases:

- Their refresh token, the credential used to get new access tokens, has been lost.
- A used refresh token was sent again more than 30 seconds after its first use. This ends the customer's connection.
- Their refresh token is approaching expiry. It lasts at most 1 year from the code exchange, and the new link should happen before it runs out.

A leaked token follows a stricter order. Unlink the moving company first, and link it again only afterward.